**Q: Which Claude models can an iOS app reach through App Attest? Any off limits?**

An iOS or macOS app authenticated with App Attest can call every Claude model that's available to all customers. Two things are closed to it: models that need special access, such as Claude Mythos models, and relaxed safeguards.

Your organization's own standing doesn't lift those limits. Even if it holds that access through the Cyber Verification Program or a similar program, the app doesn't inherit it. The reason is distribution: App Attest lets the app call the Claude API directly from a device, and anyone can install your app.